To confirm that no Access Transparency event was removed or altered after Anthropic committed it to your organization's transparency log (in beta), you run a verifier on infrastructure you control. One route is writing it yourself. The log follows the C2SP tlog-tiles format, so choose a tlog-tiles library with support for ECDSA note keys. The ready-made route is an open-source program from Anthropic that ships as one Go binary, named `axt-verify`. With Go 1.27 or newer available, this command installs it:

```bash
go install github.com/anthropics/axt-verify/cmd/axt-verify@latest
```